An energy-audit tool has Claude crunch a year of smart-meter readings in the code execution sandbox. When an analysis halts early, the developer copies the visible text into a fresh prompt and asks Claude to finish from those notes.

The Claude API can resume the original turn instead. A response with `stop_reason: "pause_turn"` means that the server-side tool loop hit its iteration limit. Add that response to `messages` as a new assistant message, with nothing edited, and make another request. The server picks up where it left off. In Python:

```python
messages.append({"role": "assistant", "content": response.content})
response = client.messages.create(
    model="claude-opus-5-6", max_tokens=16000, messages=messages, tools=tools
)
```

No extra user message is added. Because code execution responses have a `container`, a manual loop also passes the last `container.id` as `container`. Without it, files written before the pause are gone.